An application that moves from SDK middleware to the `fallbacks` request field for its refused Claude API requests should recheck its speed-related setup, because Anthropic specifies what to set separately for each way of falling back. The speed at which the fallback attempt runs is likewise fixed by documented rules and need not be guessed. Both points belong to the Claude Platform topic of fallback with fast mode.